When a shopper uploads a floor plan, a furniture retailer's backend should get the layout agent working at once. The current code creates a run, waits, and then posts the first request separately.

With Claude Managed Agents (beta, header `anthropic-beta: managed-agents-2026-04-01`), the optional `initial_events` field on CreateSession sends events at creation and starts the agent loop in the same call:

```json
{
  "agent": "agent_abc123",
  "environment_id": "env_abc123",
  "initial_events": [
    { "type": "user.message", "content": [{ "type": "text", "text": "Suggest a layout for this living room." }] }
  ]
}
```

The list holds at most 50 events, and only two types are accepted: `user.message` and `user.define_outcome`. A `system.message` is not allowed there, and neither is any of the tool-result kinds. Validation is all-or-nothing, so the retailer cannot count on the valid events going through when one entry in the list is invalid.